Before approving a "check current part prices" button, the finance lead at a bicycle repair marketplace asks for a monthly figure. The developer expects about 40,000 live lookups a month and has so far budgeted only for tokens.

The web search tool on the Claude API has two cost components. Searches are billed at $10 USD per 1,000, so 40,000 of them come to $400. Standard token costs for search-generated content are charged as well, which means the search fee sits on top of the token bill and does not replace any of it.

A sound estimate therefore has two lines: the expected number of searches at $10 per 1,000, and token usage measured from test requests that have the `web_search` tool enabled. Each Messages API response reports both token counts and the search count in its `usage` object.